**The same reply to every question**

Imagine a stand-in for the model that returns one fixed string on every case of a Claude API eval. A sound grader marks that run as failing. If the run gets through instead, the scoring is too lenient. Blank output serves the same purpose, and so does always answering with the majority class. Any of these deliberately bad inputs, sent through the entire pipeline, is a null baseline.